**When MLflow Skills fixes an agent bug, it patches the code first and adds tests afterward, I assume?**

The order is the reverse. In the fix workflow of the MLflow Skills plugin for Claude Code, regression tests are written before any changes are made to the agent. The plugin's marketplace listing calls this a disciplined fix workflow. It belongs to the later part of the agent improvement loop that the plugin covers with MLflow, where targeted issue fixing follows tracing and systematic evaluation. An example prompt for this kind of work is "fix this agent issue".